`workspaceVmDiskSizeGB` is an integer key for Claude Desktop on third-party (3P) deployments, available since version 19.9903.0. It sets the size, in GB, of each user's disk for Claude's working files. The range is 10 to 100, and an unset key means 10. Lowering the value does not shrink a disk that already exists. Before Claude Desktop 19.28495.0, the key's name is `coworkVmDiskSizeGB`; later versions read both names.

```json
{ "workspaceVmDiskSizeGB": 40 }
```